**Finding out what a Managed Agents session has mounted**

Seeing which GitHub repositories are attached to a Claude Managed Agents (beta) session takes one list call on the session's resources. From the command line, run `ant beta:sessions:resources list`. PHP code uses `$client->beta->sessions->resources->list()`, while Java and Rust chain methods as `client.beta().sessions().resources().list()`. Go and C# capitalize the names: `client.Beta.Sessions.Resources.List()`. For Python, TypeScript and Ruby, the call is `client.beta.sessions.resources.list()`.